Two friends are each designing an app, one for diary writing and one for exam revision. Both struggle to decide which requests should stay on the phone and which need a handoff to another model.

Anthropic gave two matching examples when it announced Claude support for Apple's Foundation Models framework, Apple's native Swift access to models, on June 8, 2026. A journaling app can generate daily prompts on-device, then ask Claude to find threads across months of entries. A study app can define a term on-device, then hand off to Claude when the student follows up with "why does this matter for everything else we've covered?" In both, Apple's on-device model does the fast, local task first. Claude takes the request that reaches across much more material, and Anthropic's Swift package makes that handoff possible.